`deletion_protection` is on unless you turn it off. In the Anthropic Terraform provider, the argument's default is `true`, and while it is on, the provider stops with an error instead of destroying or replacing the resource. Importing a resource doesn't avoid the default, and neither does having created it with an earlier provider build. Resources with the argument include `anthropic_workspace`, `anthropic_service_account`, `anthropic_federation_rule`, and `anthropic_skill`, and each one's page on the Terraform Registry shows it.